# Troubleshooting: "Captured content" 503 keeps coming back for one organization

**Symptom.** A Compliance API export of local sessions (sessions that run on users' machines) calls `GET /v1/compliance/apps/sessions/local/{session_id}/messages` and repeatedly gets a 503 of type `overloaded_error` for the same organization:

```text
Captured content is temporarily unavailable. Try again shortly.
```

**Likely cause.** Find out whether that organization uses customer-managed encryption keys. If it does, the messages endpoint sends this body for each page holding content that the key cannot decrypt. The key may have been disabled, revoked or destroyed, or it may be unreachable. The error lasts until the key can be used again.

**Why the response does not confirm it.** A passing outage and an unusable key produce identical wording. Recurrence for that one organization is the only evidence pointing at the key. Looking for `not_captured` will not help, because the API never reports a key problem that way.

**Resolution.**

1. Treat the recurring error as persistent and stop walking this organization's transcripts.
2. Open your key management service and check the key's status.
3. Let the rest of the export proceed. Other linked organizations' transcripts are unaffected, and so is session metadata in every organization.
4. On a later run, begin each session's walk again with no `page` parameter. A messages page cursor expires 24 hours after the first page of its walk.

**Escalation.** Local session 503s that recur across runs normally go to your Anthropic representative together with the `request-id` response header. The key case has an extra condition: get in touch only if the error continues while the key is usable. For a service-wide incident, look at status.anthropic.com.